`output_config.effort` in the Messages API sets how many tokens Claude Sonnet 5.5 spends, and its recommended first value is `high` unless the workload is agentic or latency-sensitive. Agentic coding and multistep tool use begin at `medium` when tasks are well specified, then move to `high` for harder or longer ones. Chat and other work where latency matters begin at `medium` or `low`. The top two levels, `xhigh` and `max`, are only for cases in which evals show a gain in quality.